**200 characters or 500: which cap applies to a tool search?**

The length allowed for a tool search in the Claude API depends on how the search is written. A Python `re.search()` expression may run to 200 characters and travels in a field called `pattern`, as in `{"pattern": "weather"}`. A search phrased in natural language may run to 500 characters and travels in a field called `query`. The shorter cap belongs to the regex variant, `tool_search_tool_regex_20251119`, and the longer one to the BM25 variant, `tool_search_tool_bm25_20251119`. Claude 4.5 and later models can use either.